**Why extra lines in a Claude Code skill keep costing tokens**

Text that a skill loads in Claude Code doesn't leave after one reply: it remains in context from turn to turn, and you pay for every line repeatedly in tokens. A paragraph explaining the reasoning behind a step therefore adds an ongoing cost that a direct instruction avoids. State the action, skip the story of how and why, and judge the text as strictly as CLAUDE.md content. This discipline is aimed at the skill's body, the Markdown instructions in `SKILL.md`.